An IT administrator, Håkon, has been asked to stop employees' Claude Code sessions from talking to each other across the whole company. Emailing instructions to every developer hasn't worked.

Administrators can restrict cross-session messaging for an organization in Claude Code managed settings by combining deny rules with a refusal of incoming messages:

```json
{
  "permissions": {
    "deny": ["SendMessage", "ListAgents"]
  },
  "crossSessionInbound": "refuse"
}
```

The deny rules remove the tools Claude uses to send messages and list sessions. Claude Code still binds each session's inbox socket, the local endpoint where messages are delivered, but it drops every message that arrives there without delivering anything to Claude. Håkon warns teams that denying `SendMessage` also removes messaging to subagents and agent-team teammates, since the same tool serves both.